To cover both guideline compliance and bugs, Anthropic's code-review plugin splits a review among four agents working at the same time: two on sonnet (numbers 1 and 2) for CLAUDE.md guideline files, and two on Opus (numbers 3 and 4) for bugs. The pull request's title and description go to each one as context on the author's intent. What comes back is a list of issues, each described and labeled with a reason like "bug" or "CLAUDE.md adherence". This is step 4 of `/code-review` in anthropics/claude-plugins-official.